**Porting guide: from "put this key" to Managed Agents memory writes**

Developers who expect one call that either inserts or replaces a value need to adjust when writing to a Claude Managed Agents memory store (public beta, header `agent-memory-2026-07-22`, set by the SDK). A store holds memories, each a text file with a `path` and a `mem_...` ID, and writing is split between two methods.

| What you want | Method | What identifies the target |
| --- | --- | --- |
| Add a new file | `memories.create` | The path |
| Replace the text | `memories.update` with `content` | The `mem_...` ID |
| Move or rename | `memories.update` with `path` | The `mem_...` ID |
| Rewrite and move together | `memories.update` with both | The `mem_...` ID |

**Repeating a create does not replace anything.** If the path is taken, `memories.create` fails with `409` and `memory_path_conflict_error`. The error carries `conflicting_memory_id`, the ID of the occupant, which is the kind of identifier `memories.update` needs if you decide to change that memory.

**A move is an update.** Keep the object that `create` returns and pass its ID along. In Python, with `store` an existing memory store:

```python
mem = client.beta.memory_stores.memories.create(
    store.id,
    path="/preferences/formatting.md",
    content="Always use tabs, not spaces.",
)

client.beta.memory_stores.memories.update(
    mem.id,
    memory_store_id=store.id,
    path="/archive/2026_q1_formatting.md",
)
```

Only `path` is supplied in the second call, so it is a rename. Had `/archive/2026_q1_formatting.md` already held a memory, the call would have returned the same `409 memory_path_conflict_error`.

**The status code alone is ambiguous.** A `409` has two possible meanings in this API. `memory_path_conflict_error` reports an occupied path, whether reached by a create or a rename. `memory_precondition_failed_error` reports that a `content_sha256` precondition, an optional content-hash check on `memories.update`, did not match. Ported error handling should tell the two apart.